**How Plugins API rate limits are counted**

Rate limits in the Claude Enterprise Plugins API are counted across all of an organization's keys. They are separate from the organization's other Admin API limits. A read that passes `organization_id` counts against the limit of the organization in which the key was created. If the key has no organization of its own, that read counts against the parent organization's limit.